**Why does one huge session return 400 when my parameters work everywhere else?**

*I pull local session messages through the Claude Compliance API. The call succeeds for most sessions, but one enormous session fails with a 400. What did I get wrong?*

Possibly nothing. Check whether `error.details.error_code` is `transcript_page_read_limit_exceeded`. The local session messages endpoint can return that code for a very large session, with a message saying that a page of the transcript is too large to read, and it can happen when all parameters are valid. Local sessions are the ones running on users' machines, whereas remote sessions run in the cloud.

Don't resend the identical request. Give this code its own branch, separate from the usual 400 handling of fixing a parameter and resending.